**I'm cleaning up after pausing an agent on our self-hosted Claude Managed Agents server. The Claude docs have examples for things like archiving a session. Can I paste those as they are?**

Check the host before you run them. Requests meant for your self-hosted server must go to `$ANTHROPIC_BASE_URL`, the address that points at that server. If an example targets `https://api.anthropic.com` and you leave it unchanged, the credential in your request goes to Anthropic. That credential is either your single sign-on token or your server's API key, depending on how you authenticate. Swap the host in every example you borrow, whether it archives a session, updates a session's tools, or lists events.